**Q: What can an agent do with its session token inside an openshell-policy sandbox? Could it touch another session?**

The agent can read its own session token, and its shell can use the six routes allowed by the base policy in Anthropic's openshell-policy quickstart. Four of those routes are pinned to the agent's own Claude Managed Agents session, so the sandbox policy confines them.

The remaining two, the work item routes, are pinned only to the environment. For those, the policy is not what keeps the agent away from another session. That job falls to the API's check of the token. The README lists this under what the quickstart does not cover.